Report-card week brings a school-software company its heaviest load, as teachers draft comments for whole classes at once. The company holds a Priority Tier commitment and runs the drafting feature on Claude Sonnet 4.6. Its capacity plan for an upgrade to Claude Sonnet 5.6 has a row that reads "covered by existing commitment."

That row has to change. Claude Sonnet 5.6 doesn't support Priority Tier, so a team with a commitment needs to plan Claude Sonnet 5.6 capacity without it. The change matters to teams arriving from Claude Sonnet 4.6, Sonnet 4.5, Sonnet 4 or Haiku 4.5, and it belongs to the group of changes that can affect an application even when every request succeeds.

The revised plan should also use fresh token numbers. Coming from those same models, identical text produces about 30 percent more tokens on Claude Sonnet 5.6, depending on the content.